The parallel-pull rule in the growth-pulse skill of Anthropic's Small Business plugin says that every connector call goes out in one batch. The pulse routinely touches five or six systems. The rule also governs failures: Claude is to record them internally and list them once in the appendix, and never to surface a connector error in the middle of the brief.